**Is a strict system prompt enough to guard deploys?**

*I've told Claude in its system prompt never to deploy until it sees the test result. I'm using async tools on Claude Platform. Done?*

Not yet. That rule depends on Claude reading a tool result correctly, and Claude's reading should never be what holds a risky step back. With async tools, a result can appear much later in the conversation than its call, and text in another tool's output can look like the result Claude is waiting for. Claude sometimes treats such text as real.

The main safeguard is your application's code. Whenever a deploy, refund, payment or similar step needs an approval or a check first, make the function behind the tool enforce it and refuse to run otherwise.